**Questions from a new teammate: why four cloud clients for Claude?**

*Our repository imports several client classes with similar names. Are they aliases?*

No. Each one is the SDK client for a different way of reaching Claude through a cloud provider: `AnthropicBedrockMantle`, `AnthropicBedrock`, `AnthropicAWS` and `AnthropicGoogleCloud`.

*Two of them say Bedrock. Which is which?*

`AnthropicBedrockMantle` is the client for Claude in Amazon Bedrock. `AnthropicBedrock` belongs to the legacy integration, which runs through `bedrock-runtime`. That legacy route offers both global and regional endpoints, and some features are not supported on it.

*How do I recognize a model ID meant for Claude in Amazon Bedrock?*

It begins with the prefix `anthropic.`. Before relying on a feature or a region there, look it up in the documentation for that platform, since availability and regions are listed for it specifically.

*Is `AnthropicAWS` a third Bedrock client?*

It serves a separate offering, Claude Platform on AWS. Requests there are authenticated with SigV4, the AWS request-signing scheme, and short-term API keys are supported too. Its setup involves a `workspace_id` setting and region requirements.

*And the Google one?*

`AnthropicGoogleCloud` is the client for Claude Models on Google Cloud (Anthropic managed). Some features are unsupported on that platform, so code that works against another client should be checked against its list of unsupported features before being moved over.

*What should I confirm when I open an unfamiliar service?*

Read the client class first. It tells you which platform the service uses, and therefore which platform's rules on model IDs, authentication, regions and features apply.